**What deposition-prep does for PD 57AC statements**

The deposition-prep skill in Anthropic's litigation-legal plugin lists five tasks Claude will take on for trial witness statements under PD 57AC in England & Wales. It prepares question prompts to elicit the witness's actual recollection. It captures and organizes what the witness says, in the witness's words. It generates the list of documents the witness was shown. It runs a PD 57AC compliance checklist against a statement the witness has drafted. It drafts the solicitor's certificate of compliance. The skill summarizes: "I help you get the witness's evidence into the statement. I don't write the evidence."